Whether a newly launched feature is added to a custom role without admin action depends on how the role's capabilities were granted. On Claude Enterprise plans, automatic pickup of new capabilities at launch happens for roles using "All capabilities" or "All generally available." An admin who prefers to decide feature by feature chooses "Only selected," under which the role contains just what was selected. All three values belong to the Capability access option on the role editor's Capabilities tab.